A technical writer starts her first task in Anthropic's computer-use-best-practices demo from claude-quickstarts. Text in several colors scrolls through the terminal, and she wants to know which lines are which and where the record of the run goes.

A `python -m computer_use` run streams four kinds of output. Dim text is the model's thinking. Cyan lines are tool calls, and yellow lines are tool results. There is also a `[usage]` line. The run prints a path in the form `trajectory: runs/...` as well.

The demo's `first-run` skill, the instructions Claude follows to guide a new user, tells Claude to narrate what this streamed output means while the task runs. When the task finishes, Claude is told to point out the `trajectory: runs/...` path. The next phase opens the trajectory viewer, where the newest run can be reviewed.